Sometimes a user of the Legal Builder Hub, a plugin in Anthropic's claude-for-legal repository, only wants a skill to stop running. The user may plan to turn it back on later, or may want its configuration preserved, so the files need to stay. Since uninstalling deletes files, the hub's `uninstall` skill directs Claude in that situation to propose a different command, `/legal-builder-hub:disable`.